`anthropic/brand_styling/apply_template.py` is the script-as-tool example in Anthropic's article "Building agents with Agent Skills" (January 22, 2026). It imports `Presentation` from `pptx`, requires exactly one `<pptx>` argument, and loops over `prs.slides`. Given any other number of arguments, it prints a usage line and exits. The skill's `slide-decks.md` points to it as `./apply_template.py` for updating a pptx file in place. That document also sets the colors: intro/outro slides use background `#141413` with oat foreground, and section slides use background `#da7857` with foreground `#141413`.

```python
# anthropic/brand_styling/apply_template.py
import sys
from pptx import Presentation

if len(sys.argv) != 2:
    print("USAGE: apply_template.py <pptx>")
    sys.exit(1)

prs = Presentation(sys.argv[1])
for slide in prs.slides:
    ...
```